**We ship our own add-in manifest for Office agents on Bedrock, and everybody should report to the same OpenTelemetry collector. Can that just go in the manifest?**

It can. In a direct provider deployment (Amazon Bedrock, Google Vertex AI, or a gateway) on Microsoft Office, append the two collector keys as query string parameters to the taskpane URL in your custom add-in manifest:

```
https://<addin-host>/taskpane.html?otlp_endpoint=https://otel-collector.your-domain.com&otlp_headers=Authorization=Bearer%20<token>
```

`otlp_endpoint` is the collector's base URL, and `otlp_headers` holds optional authentication headers. URL-encode the values; in the example, the space after `Bearer` is written as `%20`. The configuration applies to every user who installs the manifest. If an Entra claim or a bootstrap endpoint response also supplies a value, it overrides the one in the manifest.